During a handover at a parcel-locker operator, the incoming developer opens claude.ai to read the credentials sent to the team's prompt-vetting server. She sees header names and no values, and she is about to add one more header and move the server to a new address.

Custom request headers in Inference hooks are write-only. A Claude Enterprise organization can define up to 16 static headers, sent with every verdict request so its AI security server (the endpoint returning allow or deny verdicts) can authenticate the caller. Values are stored encrypted and never shown again.

She needs all the values from elsewhere. Saving any header change requires re-entering every value. **Test connection** uses what is currently in the form, so values must be typed in before testing. Changing the endpoint URL clears all stored values, which keeps credentials from reaching a new destination.